`cost_code` is a sample key in the `tags` object of a Claude Compliance API local session:

```json
"tags": {
  "cost_code": "CC-4410"
}
```

Users in eligible Claude Enterprise organizations can set tags on a Claude Code or Cowork session running on their machine, provided it isn't in a claude.ai project. The list, retrieve and messages endpoints for local sessions each return the object, formatted like a chat's `tags` object.